A share value of $43 at a 9.0% WACC and 2.5% terminal growth, rising to $52 at 8.0% and 3.0%, appears in an example two-way table in `valuation-methodologies.md` from Anthropic's initiating-coverage skill. That table of weighted average cost of capital against terminal growth rate is one of four tests. The others are Base/Bull/Bear revenue growth cases, operating leverage scenarios for margins, and, when the exit multiple method sets terminal value, the terminal multiple. The file says always to run this DCF sensitivity analysis.